`/employment-legal:matter-workspace close <slug>` archives a matter and never deletes it. Part of the employment-legal plugin in Anthropic's claude-for-legal repository, the command logs the close date in the matter's `history.md` and moves its folder:

```
matters/<slug>/  →  matters/_archived/<slug>/
```

Both paths are under `~/.claude/plugins/config/claude-for-legal/employment-legal/`. A closed matter is no longer active, but it remains readable for retention and conflicts purposes.